**Custom rate limits on the Claude API**

Custom rate limits for the Claude API are a topic for Anthropic's Sales team, and an organization interested in them should contact Sales. This route differs from the usage tier system, in which an organization's rate limit depends on a tier that increases automatically from Tier 1 to Tier 4 as thresholds are reached. Tier increases happen through API use, while custom rate limits begin with contacting Sales.